**Q: I've been joining the streamed deltas from Claude Managed Agents and saving the result as the agent's final answer. That's the same text, isn't it?**

Not reliably. In Managed Agents (beta header `managed-agents-2026-04-01`), `event_delta` events are best-effort and may stop under load, so the preview is only a scratch buffer. Save the buffered `agent.message` event that follows, which carries the complete content and is the record. Every delta for a message can be shed, leaving your accumulated snapshot holding the previous message. Check ids before comparing the two. In this Python fragment, `snapshot` is the accumulated preview event, or `None`:

```python
if ev.type == "agent.message":
    has_preview = snapshot is not None and snapshot.id == ev.id
    final = "".join(b.text for b in ev.content if b.type == "text")
```